**Code review: an MCP tool-change listener**

The function under review is Python pseudo-code for an AI application acting as a Model Context Protocol (MCP) host, under protocol version 2026-07-28. It illustrates a pattern, so its names should be read as pseudo-code. `client` is the MCP client connected to one server, and `app` is the AI application.

```python
# Pseudo-code for AI application notification handling
async def follow_tool_changes(client):
    async with client.listen(tools_list_changed=True) as sub:
        async for _event in sub:
            tools_response = await client.list_tools()
            app.update_available_tools(client, tools_response.tools)
            if app.conversation.is_active():
                app.conversation.notify_llm_of_new_capabilities()
```

*The subscription.* `client.listen(tools_list_changed=True)` opens a listen subscription, and the `async with` block holds it open. This matches how an MCP application works: it keeps a notification stream open for the changes it cares about, here tool list changes.

*The loop body.* The event value is never read. Each arrival triggers `client.list_tools()`, and the result goes straight to `app.update_available_tools`, so the tool registry (the application's record of available tools) is refreshed immediately.

*The conversation check.* When `app.conversation.is_active()` is true, the code calls `notify_llm_of_new_capabilities()`. This step updates the LLM's available capabilities. An ongoing conversation gains access to the most current set of tools, and the LLM can adapt dynamically to new functionality as it becomes available.

*Reviewer's cautions.* Tool list notifications are available only from servers that declared `"listChanged": true` in their tools capability. The function also refreshes only when an event arrives. MCP notifications are best effort and may not all be sent or received, particularly across transport reconnects, so the application should poll as well.